An engineer at a retailer works out which connectors are off limits in claude.ai by scanning employees' requests and looking at how each was decided. One day she finds a barred connector for which no request exists at all, and assumes her data is corrupt. It isn't. A Connector Request Block, which stops members from asking for one directory connector, can exist for a connector that nobody asked for. It is also independent of a Connector Request's `status`, so that field cannot tell her whether a block is in place. She should read the blocks directly from the Claude API with `GET /v1/organizations/connector_request_blocks` and the header `anthropic-beta: ce-connectors-2026-09-16`. This endpoint is part of the beta Connectors API, for Claude Enterprise organizations without HIPAA readiness enabled.